**Am I right that the examples in the Zoom plugin's rest-api skill show how to chain calls together, but I shouldn't treat them as the final word on Zoom Phone paths?**

Yes, that matches the plugin's own guidance. In the Zoom plugin for Claude, found in the anthropics/knowledge-work-plugins repository, the Phone reference file `skills/rest-api/references/phone.md` is meant for endpoint discovery and inventory. The skill's `examples/` folder has a different job: it is for orchestration patterns, and the reference says to use it "not as the canonical source of path names." When you need the exact method and path of a Zoom Phone operation, take it from the reference file, whose entries are generated from the official Zoom API Hub `paths` object.